If you are tracing where the cost of session reviews on a self-hosted Claude Managed Agents server shows up, look to the account that pays for the server's model calls. Every review made by risk detection goes out as a Claude Haiku 5.5 call over the server's configured route to the model. The party on that route, which charges you for the calls, is the server's inference provider.